A freelance developer is writing a small Windows program for a book club. It only has to react when the call starts and when a message arrives, so she plans to write handlers for those two moments and skip everything else.

The Zoom Video SDK for Windows does not allow skipping the rest. It delivers events through the observer pattern: the app subclasses `IZoomVideoSDKDelegate`, and the SDK calls its methods when things happen. The "SDK Architecture Pattern" guide in the partner-built Zoom plugin (anthropics/knowledge-work-plugins) states that all 80+ methods must be implemented, even if empty. Callbacks she does not need get empty bodies:

```cpp
class MyDelegate : public IZoomVideoSDKDelegate {
public:
    void onSessionJoin() override {
        std::cout << "Joined session!" << std::endl;
    }
    void onError(ZoomVideoSDKErrors errorCode, int detailErrorCode) override {}
    void onUserLeave(IZoomVideoSDKUserHelper*, IVideoSDKVector<IZoomVideoSDKUser*>*) override {}
    // ... and every remaining callback
};
```